Learners in a language-practice app keep a single chat with their Claude API conversation partner going for weeks. On Friday the team wants to ship a slimmer `system` prompt and a shorter `tools` list to everyone at once.

Where the app's harness allows it, the new configuration should go to new conversations only. A chat already in flight pays for a changed `system` or `tools` with a restarted prompt cache. On models that run the preserved-thinking check (Anthropic's Preserved thinking page lists them), the thinking blocks holding the model's earlier reasoning in that history also become invalid. If old chats cannot stay on the old configuration, the team should state both costs in its report on the change.

For rarely used tools, the form that stays valid is declaring them up front with `defer_loading`, so that their definitions load only when needed.